**Q: Any terminal commands for checking that my Zoom Meeting SDK app and its signature route are actually up?**

The Meeting SDK preflight runbook in the partner-built Zoom plugin (Anthropic's knowledge-work-plugins repository) supplies two `curl` commands. Both use the `MEETING_SDK_BASE_URL` variable for the app's base URL.

```bash
# 1) Verify signature endpoint responds with JSON
curl -sS -i "$MEETING_SDK_BASE_URL/api/signature"

# 2) Verify app page is reachable and returns HTML
curl -sS -i "$MEETING_SDK_BASE_URL"
```

The first checks that the signature endpoint responds with JSON. The second checks that the app page is reachable and returns HTML. According to the runbook, the expected result is valid JSON or HTML from these endpoints, and generic 404 or 502 pages mean the check did not pass.